**Worked Example: Tracing a Session's Status in Claude Managed Agents**

A session in Claude Managed Agents is a stateful interaction with an agent, and it always has one of four statuses:

```
rescheduling -> running <-> idle -> terminated
```

Consider a session whose agent is refactoring a repository.

**The developer sends a task.** The session was `idle`. Receiving the new event moves it to `running`, the status in which the agent is actively working.

**A second instruction follows at once.** The developer sends another `user.message` while the agent is still busy. This is allowed, as events can be sent in both `running` and `idle`. Messages wait in a queue and are processed in order.

**A retryable error occurs.** The status becomes `rescheduling`. The session is being scheduled again and is ready for the orchestration system to pick it up. Errors themselves are reported as `session.error` events in the stream, and none of the four statuses stands for "error".

**The agent finishes.** With the current work done, the session returns to `idle` and waits for input. A further event would send it back to `running`, and this cycle can repeat.

**The session ends.** Eventually the status reads `terminated`. The session can no longer be used, and the change cannot be undone. The status alone does not reveal whether the refactoring session completed or met an unrecoverable error, since both lead here. The developer fetches the session to find out which happened.